# How to keep one AGENTS.md for Claude Code and your other coding tools

`AGENTS.md` is an instruction file that several coding tools can share, and `CLAUDE.md` is the file of persistent instructions that Claude Code reads at the start of every session. Claude Code can read `AGENTS.md` directly, but it doesn't always do so. An import bridges the gap in three situations:

* The project also has a `CLAUDE.md`.
* **Project instructions** in the `/config` panel is set to `claude-md`.
* The session can't load `AGENTS.md`, for example on a Claude Code version before v2.1.277.

**Step 1.** Put a `CLAUDE.md` next to `AGENTS.md` and give it the import line `@AGENTS.md`.

**Step 2.** Write anything meant only for Claude below that line:

```markdown
@AGENTS.md

## Claude Code

Use plan mode for changes under `src/billing/`.
```

The shared rules stay in `AGENTS.md`, and the section under the `## Claude Code` heading holds what only Claude needs.

**Step 3.** In your next session, run `/context all`. The setup is in place when `CLAUDE.md` is listed under **Memory files**.

Don't confuse the `@AGENTS.md` line with the `/import` command. Running `/import` brings a supported coding agent's configuration into Claude Code. It appends a one-time copy of instruction files such as `AGENTS.md` to the matching `CLAUDE.md`, and it carries over MCP servers, commands, subagents, and skills. That suits a move into Claude Code. To keep `AGENTS.md` as the single file that every tool shares, use the `@AGENTS.md` line.